**One automatic retry before an MCP server needs authentication**

A single `403 Forbidden` or `401 Unauthorized` on a tool call does not put an MCP (Model Context Protocol) server that uses generated headers into the needs-authentication state in `/mcp`. Claude Code first obtains new headers, reconnects using them, and tries the call one more time. The state is set only when this second attempt fails too. The new headers come from automatically running the server's `headersHelper` command again, subject to the trust rule for project and local-scope servers.